Access Transparency is enabled per workspace, and permanently, in the organization that carries traffic for Enterprise Frontier Safeguards (EFS) customers. The feature is a Compliance API record of Anthropic personnel accessing your data. Turning it on for one workspace leaves the rest without records, except when it is already on for the whole organization. This rule covers Claude Platform, Claude Platform on AWS, and Claude Models on Google Cloud (Anthropic managed).